**`fetchOptions`: scope and precedence**

`fetchOptions`, in the Anthropic TypeScript SDK (`@anthropic-ai/sdk`), holds `RequestInit` options, the settings given to a `fetch` call. It suits cases where those settings need to change but the `fetch` function itself should stay as it is.

```typescript
const client = new Anthropic({
  fetchOptions: {
    // `RequestInit` options
  }
});
```

Two places accept the object: the client constructor, as shown, and an individual request. When both are present, the options given with the request override those given to the client.